Some browser conversations never show up in a recruiting firm's history tool, although sourcers use Claude in Chrome daily and the tool reads the list of sessions from staff computers without errors. The cause may be that it looks in one place only. In the Compliance API on Claude Platform, a Claude in Chrome conversation can be a local session, a remote session, or a chat. The local session endpoints (`/v1/compliance/apps/sessions/local`) return the classic side panel and scheduled shortcuts as `product_surface` `claude_in_chrome`. To cover the other two forms, the tool also queries `/v1/compliance/apps/sessions/remote` and the chat endpoints, all with the same Compliance Access Key and `read:compliance_user_data` scope. The session endpoints are limited to Claude Enterprise organizations, and Claude in Chrome coverage is in beta.